`FileUploadParams` is the parameter class, in package `com.anthropic.models.beta.files` of the Anthropic Java SDK, that carries a local file to the beta upload method `client.beta().files().upload(...)`. Its builder has a `.file(...)` method that accepts a `java.nio.file.Path`. The object that comes back has an `id()` method, and that file ID is what a Managed Agents session later refers to when it mounts the file.

```java
import com.anthropic.models.beta.files.FileUploadParams;
import java.nio.file.Path;

var file = client.beta().files().upload(FileUploadParams.builder()
    .file(Path.of("data.csv"))
    .build());
System.out.println("File ID: " + file.id());
```